**I freed up the memory directory an hour ago and the session still hasn't moved. It shows `idle` and `requires_action`. Am I supposed to nudge it?**

Yes, send the session a `user.interrupt` event. In Claude Managed Agents (beta), when a self-hosted worker claims a session and cannot mount its memory store, the worker writes the failure to its log and fails the work item. The session then sits `idle` with a `requires_action` stop reason, and no error event is emitted, so the worker's log is where the explanation lives.

Repairing the host is the first half of the recovery. The `user.interrupt` event is the second half: it puts the session's work back in the queue, and whichever worker claims it next tries the mount again. Send it only after the cause is fixed.